A consultant builds the same menu-description tool for two restaurant groups. At the first, opening the Claude Console shows Google's consent screen. At the second, staff with `roles/claude.admin` are blocked outright.

A likely difference lies in the Google Admin console. Google treats the Claude Console of Claude Models on Google Cloud (Anthropic managed) as a third-party app, so the **Unconfigured third-party apps** setting applies to it. The setting is at **Security > Access and data control > API controls > Settings**, and the Google Workspace or Cloud Identity administrator controls it. With any value other than **Allow users to access any third-party apps**, Google can block people instead of showing the consent screen.

The second group's administrator fixes this by allowing the Claude Console app, and blocked staff can't use it until then. An administrator who restricts Google services might need to allow it as well.